A sales operations developer, Beatriz, has two ideas. One is a chat bot that answers typed commands in Zoom and adds details drawn from chat data. The other is a single backend that handles people, meetings, chat and phone without running four separate services.

Both appear among the high-level scenarios for Zoom Rivet listed by the `rivet-sdk` skill in the partner-built Zoom plugin for Claude. Rivet is a Node.js server framework for Zoom integrations. The first scenario is a Team Chat slash-command bot enriched with the Team Chat data API. The second is a multi-module backend in which Users, Meetings, Team Chat and Phone share one process, which uses the multi-module server composition that Rivet provides. The skill keeps the details in `scenarios/high-level-scenarios.md`, and it chains to the `team-chat` skill for app cards, command and bot UX.